**Making Claude's designs match an exact visual identity**

Matching a brand's precise look takes two things from the user: a statement of which materials to make, and a file that defines the brand. That file is the brand or style guidelines document, and uploading it is the required step before Claude creates the assets. A style guide saved as a PDF is one example of such an upload.